**Reconciliation case: the counts of approvals don't match**

An operations analyst at a Claude Enterprise organization compared two numbers. The Spend Limits API listed 14 spend limit increase requests as `approved`, while the team's script had logged only 11 calls to `POST /v1/organizations/spend_limit_increase_requests/{id}/approve`.

*Is data missing?* Not necessarily. Explicit approval by an admin is only one way to reach `approved`. A request also gets that status when another admin action raises the member's spend limit, or when Anthropic support raises a limit on the organization's behalf. All approved requests return `spend_summary` as `null`, so that field can't separate the cases.

*Did the script's direct writes close the other three?* No. The script also calls `POST /v1/organizations/spend_limits` to set per-user overrides, and setting a limit through that endpoint does not transition a pending request. The approve endpoint is the call to use for resolving one.

*Can the stored limit show which endpoint was used?* Both endpoints write the same per-user spend limit row. A spend limit is identified by its `(scope, period)` pair, and `monthly` is the only supported `period`, so a member has one override row either way. Reconciliation code should still treat `period` as an open set and key on both parts. Monthly spend resets at 00:00 UTC on the first of each calendar month, which is the boundary to use when grouping by period.

*Do members' inboxes help?* Only partly. Anthropic emails members about approvals and denials by default, but a call that passed `suppress_notification: true` sent no email.